AADSTS53000 is the error code for members blocked from Claude's Microsoft 365 connector by a Conditional Access device compliance policy. The fix is to reconnect the work or school account from a device that meets the policy, in a browser signed in to the organization. The browser matters because the connection's device record is created only if the browser can prove the device to Microsoft Entra. A compliant device used with a browser profile that isn't signed in to the organization is treated as not compliant.